An IT lead at a manufacturer hosts a parts-lookup server inside the company's private network. It speaks the Model Context Protocol (MCP), and engineers want Claude to query it, but the server isn't open to the internet.

Entering its internal address as a custom connector won't work by itself, because Claude connects to custom connectors from Anthropic's infrastructure and must reach the server from the public internet on port 443. For a server on a private network, the option to look at is an MCP tunnel. This route is tied to the plan: if the organization is on Claude's Enterprise plan, the IT lead can check whether an MCP tunnel fits. A server that is merely behind a firewall is a different case, handled by allowing Anthropic's outbound IP ranges.